Does your host hand your code a signed token that states what the workload is? That one question settles how backend code should authenticate to the Claude API. A service that issues these tokens is called an identity provider, and many platforms call them OIDC tokens. When a CI job, server or cluster has one, use Workload Identity Federation. When a server lacks one, the credential to use is a Developer API key.